**`owner.type` of `organization`**

On a plugin object in the Claude Enterprise Plugins API, `owner.type` says whose marketplace (plugin container) the plugin lives in. The value `organization` appears like this:

```json
"owner": { "type": "organization" }
```

Such a plugin can be managed through the API, with one exception: if its marketplace is synchronized from Git, it cannot receive uploads or be deleted through the API. Who can use the plugin is determined by its installation settings, which can be set for the whole organization or for one group.